A general goal to "improve detection" tells a security team less than a clear picture of which attacker techniques it can detect and which it cannot. For that reason, Anthropic's Zero Trust for AI agents guide advises mapping detection coverage technique by technique. The reference it recommends for the mapping is a standard vocabulary of attacker techniques that most detection tools have already adopted: MITRE ATT&CK.